Each time Ingrid tweaks the wording of a skill in the Claude Code plugin she is writing for her design team, she quits Claude Code and launches it again to see the effect. She does this a dozen times an hour.

The `/reload-plugins` command covers this case. A plugin is a directory of components such as skills, agents, hooks, and MCP servers, and Ingrid loads hers for one session with the `--plugin-dir` flag:

```bash
claude --plugin-dir ./design-review
```

When she edits the plugin's files during that session, she runs this command inside Claude Code to load the changes:

```text
/reload-plugins
```

Her loop becomes saving the edited `SKILL.md`, running `/reload-plugins`, and invoking the skill again in the session she already has open.